**Memo: should our Claude ticket router move to a cascade?**

*A hypothetical memo from an engineer to a support operations manager.*

Our router sends each ticket to the Claude API once, and one prompt lists every intent category with sample tickets. Next quarter's product launches take us from 16 categories to 27. Every added class needs examples of its own, and at 20+ categories a single prompt can become unwieldy.

**The proposal.** We would replace the one classifier with a mixture of classifiers. The intents get arranged in a taxonomic tree, with broad groups at the top and specific intents below. A classifier sits at every level, so a ticket cascades downward until it reaches a specific intent.

**What we gain.** Each parent path can have a separate prompt, written for that group of tickets alone. That makes classification more targeted and context-specific, which can improve accuracy and give customer requests more nuanced handling.

**What we pay.** A ticket would pass through several classifiers where it now passes through one, and that can increase latency. Anthropic recommends building this kind of hierarchy on Haiku, its fastest model, so the prototype will call `claude-haiku-5-5` at every level.

**What I need from you.** Our evaluation script will produce accuracy and cost per classification for both designs, but it cannot name a winner without clear thresholds to measure against. Please agree on those thresholds with me, so that we can compare the single prompt and the cascade impartially over many tickets and see what still has to change to meet your requirements.